**Q: I spent weeks building custom roles and model access settings in our Claude Enterprise org. Once we switch to Claude Desktop on a cloud provider, those still decide what shows up in the model picker, right?**

No, plan to set them up again. Custom roles and model access settings are set in your Claude Enterprise organization. Claude Desktop on 3P, meaning Claude Desktop running on a third-party cloud provider, works differently: your organization's own configuration decides which models the picker offers to users.

As the admin running the move, add this work to your migration plan and recreate the role and model arrangements you depend on in the Claude Desktop on 3P setup.